**Q: I ran a whole Claude Code session with permissions bypassed. I assumed the session remembered that, but after `claude --continue` it wasn't in bypass mode anymore. What happened?**

The `bypassPermissions` mode is not carried over when you resume from the terminal. A session that ended in it starts in whichever permission mode a brand-new session would start in.

To bypass permissions again, you have to enable it at launch. One way is a launch flag, for example:

```bash
claude --continue --dangerously-skip-permissions
```

The other way is a setting: `permissions.defaultMode: "bypassPermissions"` placed in your user settings, in settings passed with `--settings`, or in managed settings. Note that `--settings` is itself a flag Claude Code doesn't restore on this kind of resume, so pass it again.